**What makes a usable MCP evaluation question**

A question for evaluating a Model Context Protocol (MCP) server needs one clear answer that string comparison can check, and that answer must not change over time. Reaching it should take multiple tool calls and deep exploration while using nothing but non-destructive operations. The question should reflect a real use case that humans care about and should not rely on any other question. These six properties (verifiable, stable, complex, read-only, realistic, independent) are required by Anthropic's mcp-builder skill in the anthropics/skills repository on GitHub.